**Plugin monitors in Claude Code**

Plugin monitors are monitors that a Claude Code plugin declares. A monitor watches something in the background so that Claude can react when it changes, without pausing the conversation. With the Monitor tool, you ask Claude to begin a watch. A monitor declared by a plugin differs in how it begins: it starts automatically when the plugin is active, with no request to Claude needed.